**Q: Our sequencing data sits on the university cluster, and it's far too large to copy to my laptop. I assume Claude Science has to be installed on my own computer with the data moved over. Correct?**

No, the installation goes to the data. A scientist installs Anthropic's Claude Science wherever the data lives, which can be a laptop, a lab Linux box, an HPC (high-performance computing) login node, or a cloud VM. Data, compute environments, and agents stay on that machine.

In your situation, that would mean installing it on the cluster's login node. Claude Science runs as a daemon (a background process) with its interface in the browser. When the daemon is running remotely, you connect to it from your laptop's browser over an SSH tunnel.